Every release, Marisol checks by eye that the JSON file advertising her team's remote MCP server still agrees with what the running server reports. Last time a stale title slipped past her.

The MCP Inspector web client has done this comparison since version 2.21.0. The advertising file is a Server Card, a static JSON description of a remote MCP server. Marisol connects over Streamable HTTP or SSE and opens the **Server Card** section of **Connection Info**. The first thing there is a table listing each difference from the live connection. The card is advisory, so in every row the live value is the authoritative one.

Under the table she can read the card itself: its source, name, title, version, description, remotes and extensions info.